# Two engineers discuss resources for a recurring agent

Mara and Theo were planning a Claude Managed Agents scheduled deployment, the beta feature (header `managed-agents-2026-04-01`) that creates an agent session whenever a cron schedule fires. Their team already ran a self-hosted environment.

Theo asked what would go into the deployment. Mara said that it bundles whatever a session needs, meaning the agent and the environment plus optional files, GitHub repositories, memory stores and vaults. A `schedule` and the `initial_events` that kick off each run complete the bundle.

"Then I'll attach our repository and a memory store," Theo said.

Mara pointed out that the environment type limits the options. A deployment aimed at a self-hosted environment can take `memory_store` resources, provided that an SDK worker is used. A `github_repository` resource needs a cloud environment, and so does a `file` resource. If the job depended on attaching the repository that way, the deployment would have to target the cloud.

Theo decided that this job could do without the repository, so they kept the self-hosted environment and the memory store. He opened the deployment form in the Console and could not find a place to add the store.

"The form doesn't offer memory stores for self-hosted environments," Mara told him. The combination is supported by the platform, she explained, but the store has to be attached through the API or the SDK.

Their notes from the conversation read as follows:

| Resource | Self-hosted environment |
|---|---|
| `memory_store` | Allowed with an SDK worker; attach via API or SDK |
| `file` | Needs a cloud environment |
| `github_repository` | Needs a cloud environment |